A communications officer hops between a desk computer, a laptop, a press-room machine and a loaner. After logging in to Claude for Government in a browser on the fourth, he found that one of the earlier browsers wanted him to log in again.

He went over the browser limit. Claude for Government allows up to three browser sessions in total, where a session is one active sign-in. Separately, it allows up to six active sessions in each Claude application, such as Claude Desktop. When a new sign-in goes over one of these limits, Claude for Government ends the user's session of the same kind that expires soonest. His fourth browser sign-in therefore ended a browser session and left his Claude Desktop sessions alone. To choose which one goes, he can sign out an unneeded browser session on the web portal's **Sessions** tab beforehand.